With the Synapse.org plugin for Claude, a user can move through the hierarchies in which Synapse projects are arranged and retrieve detailed metadata and provenance for datasets. Provenance here means the record of where data came from. The plugin's marketplace listing gives the purpose of these features as understanding what datasets contain before downloading them.